**Our bootstrap server has always served `bootstrap.relaunchEnforcementHours` to Claude Desktop. After an update the value seems to be ignored. Was the key removed?**

It was moved. Claude Desktop v1.46388.1 (2026-09-04) made a breaking change to the nested served format, the JSON that a bootstrap URL delivers: `bootstrap.relaunchEnforcementHours` became `lifecycle.relaunchEnforcementHours`. That release stopped reading the old path, so move your value under `lifecycle`:

```json
{
  "lifecycle": {
    "relaunchEnforcementHours": 24
  }
}
```

Be aware of the reverse gap on devices that haven't updated, since releases before v1.46388.1 do not read the new path. The MDM / flat key name, `relaunchEnforcementHours`, did not change.